Retrieving and listing workspace resources in Claude Models on Google Cloud (Anthropic managed), with no ability to create or change them, calls for a read-only grant. Google Cloud IAM has a predefined role for that purpose, and it bundles all of the `get` and `list` permissions on workspace resources. The role to grant on the project is `roles/claude.viewer`, which carries the display name Claude Viewer.